**Pass the Claude API key as a plain Java value, no env vars. Possible?**

Yes. The Anthropic Java SDK has a client builder with an `apiKey()` method, so you can configure the key manually instead of calling `AnthropicOkHttpClient.fromEnv()`:

```java
import com.anthropic.client.AnthropicClient;
import com.anthropic.client.okhttp.AnthropicOkHttpClient;

AnthropicClient client = AnthropicOkHttpClient.builder()
    .apiKey("my-anthropic-api-key")
    .build();
```

Replace the placeholder string with your real key, from whatever place your program obtains it. The resulting `AnthropicClient` is used like any other, for example with `client.messages().create(params)`. Create it once and share it across the application, since each client has its own connection pool and thread pools that are more efficient when shared between requests.